**Where "`n` minutes plus 155 seconds" comes from**

At default settings, 155 seconds is the 75-second post-release grace added to a drain of up to 80 seconds on a Claude Code self-hosted runner. Adding the `n` deferred minutes gives the smallest stop timeout the host should use, such as `terminationGracePeriodSeconds` in Kubernetes or `stop_grace_period` in Docker Compose. The startup line `Size the stop timeout to at least` shows this total for the runner. The calculation applies whenever `--defer-shutdown-max-min <n>` is set, which takes Claude Code v2.1.238 or later in the Team and Enterprise public beta of self-hosted environments.